Three written products close a binder design session: a design panel carrying per-design scores, a validation and developability dossier, and a report stating both what was done and what went unchecked. They rest on a screen in which every candidate is refolded by structure-prediction programs, then filtered and clustered by interface confidence and agreement with the design model. Public control sequences pass through the identical screen, and public reference proteins serve as the comparison for sequence liabilities and surface properties. This workflow is declared in the Binder Gauntlet use case template in Anthropic's anthropics/life-sciences repository.